During a long board meeting, a developer's recording service lost its socket and never picked the stream back up. He had assumed the link would restore itself.

Zoom RTMS does not auto-reconnect; the developer must implement reconnection. The RTMS guide in the partner-built Zoom plugin (anthropics/knowledge-work-plugins) shows a `close` handler with exponential backoff, meaning each retry waits longer than the last:

```javascript
ws.on('close', (code, reason) => {
  console.log(`Connection closed: ${code} ${reason}`);
  
  // Implement exponential backoff
  setTimeout(() => {
    reconnect();
  }, retryDelay);
  
  retryDelay = Math.min(retryDelay * 2, 30000);
});
```

When the socket closes, the handler logs the code and reason, schedules `reconnect()` after `retryDelay` milliseconds, and doubles the delay up to a cap of 30000 ms, or 30 seconds. He writes `reconnect()` himself. The reconnection windows are 60 seconds for the signaling connection and 65 seconds for the media connection.